Two spellings opt a Go request into the Claude API's context-management beta. One is the string literal `"context-management-2025-06-27"`, and the other is a typed constant from the Anthropic Go SDK, `anthropic.AnthropicBetaContextManagement2025_06_27`. Compaction, a separate beta, can be requested with the literal `"compact-2026-01-12"`. Literals and the constant go in the same place: `Betas` on `anthropic.BetaMessageNewParams`, which is declared as a `[]anthropic.AnthropicBeta`.

```go
params := anthropic.BetaMessageNewParams{
    Model:     "claude-opus-5-6",
    MaxTokens: 16000,
    Betas:     []anthropic.AnthropicBeta{anthropic.AnthropicBetaContextManagement2025_06_27},
    // ContextManagement and Messages go here
}
```